`usage_report`, `cost_report`, `user_usage_report`, and `user_cost_report`, four endpoints of the Claude Enterprise Analytics API, were marked legacy on October 29, 2026. The Usage and Cost API received the same label that day. Legacy status did not end support: Anthropic stated that all of them remained supported. The change coincided with the beta launch of the Usage and Cost Analytics API, which reported token usage and cost for Claude Console and Claude Enterprise organizations.